Pega Blueprint, an AI-powered application design tool with a connector for Claude, produces designs that follow established architectural patterns rather than ad-hoc structure, according to its listing in the Claude marketplace. The same listing states that security and governance are built into the foundation of these designs and that data is kept under the customer's control.